The operations lead at a bike-rental software firm has booked time with three administrators so that each can approve Anthropic's agreement for their own Claude organization. One is on the Claude API, one on Amazon Bedrock and one on Microsoft Foundry, and all are linked in the Verification Portal.

A single acceptance is enough. For linked organizations, the **Platform Zero Data Retention terms** are accepted once, under **Programs**, in an organization on the Claude API. It covers linked organizations that are set to **Customer use** and aren't HIPAA-ready.

Who accepts matters. That person must be an admin of each linked organization except those on Claude Platform on AWS, Claude Models on Google Cloud (Anthropic managed), or Microsoft Foundry. Here the signer needs admin rights on the Claude API and Amazon Bedrock organizations, and the Foundry one is exempt.